**Security review: questions to ask about Managed Agents on the Anthropic-managed Google Cloud platform**

These questions apply to Managed Agents used through the beta SDK clients of Claude Models on Google Cloud (Anthropic managed). A session is a running piece of agent work, and a deployment has scheduled runs.

**When is authorization enforced?** It is enforced at the moment a session or deployment is created. No check happens during execution.

**Does removing an IAM role act as a kill switch?** It does not. A session started by that identity keeps going, and so does its deployment, which doesn't verify its creator's access again on each scheduled run.

**What is the real stop procedure?** A running session receives a `user.interrupt` event, sent by itself. After the session reaches `idle`, it can be archived or deleted. A deployment is paused or archived.

**Who can look at things in the Claude Console?** Of the predefined roles, `roles/claude.admin` alone can open it, and the way in is the Google Cloud console. Where a task is possible both in the Console and through the API or the `ant` CLI, the API or `ant` is preferred. Most of the Admin API is unavailable here.

**Whose code runs in a self-hosted worker?** The team's own code runs there, because developers write these workers themselves on this platform. The pre-built workers and the environment-key steps used with self-hosted sandboxes elsewhere don't apply.

**Are MCP tunnels in scope?** They are not, since the platform doesn't provide them. A design that depends on one needs rework.